**Can I just put a local path like `./data.csv` in my `sessions.create` call so a Claude Managed Agent can read it? I'm working in TypeScript.**

The session refers to an input file by its ID, so the file goes through the Files API first. With the TypeScript SDK (`@anthropic-ai/sdk`), open a read stream on the local file and pass it to `client.beta.files.upload`, which sits in the SDK's beta namespace:

```typescript
import fs from "fs";
import Anthropic from "@anthropic-ai/sdk";

const client = new Anthropic();

const file = await client.beta.files.upload({
  file: fs.createReadStream("data.csv"),
});
```

The object you get back carries `file.id`. That value is what the Managed Agents session references: when you call `client.beta.sessions.create`, you supply it as `file_id` in a `resources` entry. The order is upload first, then create the session with the returned ID.